A banner added to the `system` prompt to announce that a fallback model is active looks harmless, but if it stays after the switch it changes the prefix that preserved thinking verifies on the Claude API. The same holds for a prompt built from whichever model answered last, for a tool list that is re-rendered and persists, and for thinking blocks filtered out during the handoff. Changing `model` is not the edit in these cases; the accompanying change is. The breaks are reported as `system_rerendered`, `tool_set_changed`, `tool_schema_changed` or `predecessor_missing`.